**Pull request: add `worker.py`, an always-on worker for self-hosted Managed Agents**

*Summary.* This change adds a Python SDK worker for Claude Managed Agents (self-hosted, beta) that polls the work queue continuously. It uses `EnvironmentWorker` from `anthropic.lib.environments`.

```python
import asyncio
import contextlib
import os
import signal
from anthropic import AsyncAnthropic
from anthropic.lib.environments import EnvironmentWorker


async def main() -> None:
    environment_key = os.environ["ANTHROPIC_ENVIRONMENT_KEY"]
    environment_id = os.environ["ANTHROPIC_ENVIRONMENT_ID"]
    async with AsyncAnthropic(auth_token=environment_key) as client:
        worker = EnvironmentWorker(
            client,
            environment_id=environment_id,
            environment_key=environment_key,
            workdir="/workspace",
        )
        task = asyncio.create_task(worker.run())
        loop = asyncio.get_running_loop()
        for signum in (signal.SIGINT, signal.SIGTERM):
            loop.add_signal_handler(signum, task.cancel)
        with contextlib.suppress(asyncio.CancelledError):
            await task


asyncio.run(main())
```

*Authentication.* The environment key is used twice: as `auth_token` on the `AsyncAnthropic` client and as `environment_key` on the worker. It comes from `ANTHROPIC_ENVIRONMENT_KEY`, and the environment's ID comes from `ANTHROPIC_ENVIRONMENT_ID`.

*Why the signal handlers.* `SIGINT` and `SIGTERM` cancel the task that wraps `worker.run()` instead of ending the process outright. Cancellation gives the worker the chance to stop the work item it has in flight and upload changed memory files before it exits. The `contextlib.suppress` block absorbs the resulting `asyncio.CancelledError`.

*Before deploying.* The directory passed as `workdir` has to exist when the worker starts. On a new host, create `/workspace` and give the worker's user write access to it.

*Testing on macOS.* The root volume is read-only there, so `mkdir` can't create `/workspace`. Create `~/workspace`, run `echo ~/workspace`, and put the printed full path in `workdir`. Don't paste `~/workspace` itself into the code, because the SDK doesn't expand `~`.